Anthropic's canvas-design skill, part of the anthropics/skills repository, tells Claude to borrow the visual language of systematic observation when making an artwork. It describes that language as dense accumulation of marks, repeated elements or layered patterns. Claude is also told to add sparse, clinical typography and systematic reference markers, which suggest that the piece "could be a diagram from an imaginary discipline."